A veterinary clinic chain imported its long-running triage Slack channel into Terraform last week. The developer assumed that safeguards apply only to resources Terraform created itself, so she drafted a rule asking reviewers to watch imported channels by hand.

That rule is unnecessary. In the Anthropic Terraform provider, the Claude Tag channel resource `anthropic_beta_claude_tag_slack_channel` has a `deletion_protection` argument, and it starts out on for imported channels too. As long as it is `true`, the plan fails for `terraform destroy`, for a deleted resource block, and for a changed `slack` argument.

Two routes stay open despite the protection: a `removed` block and `terraform state rm`. Both end Terraform's management while keeping the channel. The Claude Tag API is in beta and limited to Claude Enterprise organizations.